Traffic to a regional travel blog has been sliding for two months, and its editor, Devon, has several separate worries. Some new articles never show up in search. Older guides seem to draw fewer visitors. A few posts rank well but are rarely clicked.

Each worry matches a skill in Google Search Console by PaidSync.ai, a plugin in the Claude marketplace. According to its listing, the skills cover four things:

- why pages are not on Google
- which queries and pages are losing clicks
- which pages earn too few clicks for their rankings, with title and description fixes
- a sitemap and robots.txt check

Devon's missing articles fall under the first skill and the fading guides under the second. The well-ranked but ignored posts fall under the third, which comes with fixes for titles and descriptions. The fourth is a check of the blog's sitemap and robots.txt file.